**Getting desktop sessions onto the LLM gateway**

Routing every Claude Code session through an organization's LLM gateway takes an extra step when developers use the desktop app. That app is one of the environments needing separate delivery, because it takes gateway routing from a different file than the managed settings file. For desktop sessions to reach the gateway, MDM has to deploy a second item next to managed settings: the desktop app's third-party inference configuration.